A research lab's paper-digest tool feeds long articles to the Claude API and gets back summaries of very different lengths. It gets throttled during conference week, and the developer can't tell whether it sent too much text or asked for too much back.

Responses from the Claude API report the two directions separately:

```
anthropic-ratelimit-input-tokens-limit
anthropic-ratelimit-input-tokens-remaining
anthropic-ratelimit-input-tokens-reset
anthropic-ratelimit-output-tokens-limit
anthropic-ratelimit-output-tokens-remaining
anthropic-ratelimit-output-tokens-reset
```

In each group, `-limit` is the maximum number of tokens allowed within any rate limit period. The `-remaining` header counts tokens left before rate limiting and is rounded to the nearest thousand, so it is approximate. The `-reset` header is the time, in RFC 3339 format, when that limit is fully replenished.

Logging both `-remaining` values on every call reveals which side drains first. If input runs low, the tool can delay its longest articles until input capacity has refilled.